**The agent in my Claude Managed Agents session refused and stopped. I assumed runtime charges end at that point, but it's an async tools session. Do they?**

Not necessarily. Under async tools, part of the Managed Agents beta, the agent issues tool calls from short scripts, and those scripts can stay open after a refusal or an error stops the agent. Session runtime keeps accruing for as long as the open scripts work, since they can hold the session in `running`.

Paused scripts aren't a guarantee of a stopped clock either: runtime can also accrue during a period in which the server has paused them.